An amateur football league generates its season calendar with a Go service that calls Claude. Small divisions work. For the largest division, with its many pitch conflicts, the response ends before any calendar appears.

Thinking, the reasoning that Claude does ahead of its answer, counts toward the output limit in the Claude Messages API. Long thinking can use all of `max_tokens` before the answer starts. The field is `MaxTokens` in Go and C#, `maxTokens` in PHP, and `.maxTokens()` in Java.

There are two direct fixes. The developer can raise the limit so that reasoning and answer both fit, or lower effort, the setting for how readily and how deeply Claude thinks. Resumable Messages, which are in beta, offer another route: they let Claude continue the same reasoning in another request.